Sam, a technical writer, installed a package in Cowork that includes a 3 MB glossary. When he clicks through its files, the glossary won't display, and he worries that Claude can't read it either. He is about to split it into small pieces.

Splitting isn't needed for Claude's sake. Cowork's in-app skill viewer, where you look through the files of a skill (reusable instructions that teach Claude a workflow), previews individual files up to 1 MB. A larger file appears in the file list marked "too large to preview", but it is still available to Claude at runtime. Sam's 3 MB glossary is past the 1 MB preview limit, which affects only what he can see in the viewer. Claude can still use the file when it works.